**Q: A coworker told me that calling Claude through Apple's Foundation Models framework is limited to iPhone and Mac. Is that the full list?**

The list is longer. Anthropic's June 8, 2026 announcement says Claude support works through Apple's Foundation Models framework on five operating systems:

- iOS 27
- iPadOS 27
- macOS 27
- visionOS 27
- watchOS 27

Every platform Anthropic named is at version 27. The support comes as a Swift package that lets apps call Claude through the framework Apple provides for native model access from Swift, and Anthropic said it would be available the day after the announcement.